Priya maintains a web application and has been asked to run security scans on it. She already does most of her coding in Claude Code and would like to set up the scan, run it and make sense of the results there, without switching to a separate workflow.

StackHawk HawkScan is a plugin that fits this need. It is listed in the Claude marketplace at claude.com/marketplace/plugins/stackhawk-hawkscan, and its listing says it lets users "Configure, run, and interpret HawkScan DAST results inside Claude Code." DAST stands for dynamic application security testing, the kind of scanning HawkScan performs.

The three verbs match Priya's three steps: configuring the scan, running it, and interpreting what comes back. To get started, she opens the StackHawk HawkScan listing, which offers an install option and a link to view the plugin's source.